Why would a prompt builder that reads the clock or a feature flag cost a conversation its earlier reasoning? Preserved thinking on the Claude API verifies that everything before a replayed `thinking` block is unchanged, and a freshly rendered `system` value differs whenever those inputs move. Storing the first rendering and replaying it exactly removes the problem, with per-session facts placed in the opening turn and updates appended as `role: "system"` messages. The `prefix_diff.py` script shows `system[i] changed at char N`, and the break is reported as `system_rerendered` (kind `system_changed`).